# Decision guide: is this Claude Code network failure tied to an old version?

Several connection problems in Claude Code come from behavior that later releases changed. Match the symptom to its version, and run `claude update` if your install is older.

| Symptom | Affected versions | Earlier behavior |
| :- | :- | :- |
| A turn stops with `Socket is closed` | Before v2.1.214 | A connection that closed while a streaming response was arriving wasn't retried. |
| First-run setup hangs on `Checking connectivity...` | Before v2.1.222 | The connectivity check used a different proxy transport with no timeout. Behind an `https://` proxy URL it could stall indefinitely and then fail, although API requests through that proxy succeeded. |
| Setup exits with `Unable to connect to Anthropic services` under managed gateway sign-in | Before v2.1.247 | The check ran even when a managed settings file, MDM policy, or policy helper set `forceLoginMethod` to `"gateway"`, or set `forceLoginGatewayUrl` without `forceLoginMethod`. |
| `API returned an empty or malformed response` behind an LLM gateway | Before v2.1.271 | A valid API message sent under a non-JSON content type such as `text/plain` ended the turn. Some gateways use that type for the non-streaming reply. |
| The check runs despite a personal gateway setting | Before v2.1.295 | The check ran on machines without managed settings even when `~/.claude/settings.json` named a gateway with `forceLoginMethod` and `forceLoginGatewayUrl`. |

Current versions skip the first-run check in both gateway cases, and also when managed settings exist but can't be read.

An update doesn't repair the network. For `Socket is closed`, send the message again after updating, and if turns keep failing behind the same proxy, examine the connection and the proxy setup.